At the end of each month, the owner of an online pet-supply store dreads finding that her accounting records disagree with what her shop and payment processor report. Her accountant asks questions that she struggles to answer.

The close-the-books workflow in Claude for small business, Anthropic's offering of ready-to-run workflows for owners, is meant for this job. Claude can do three things in it. It can check her books against Stripe and Shopify, flag anything odd, and explain the month in plain English. That explanation is something she can share with her accountant. After linking her accounting and payment tools and installing the Small Business plugin, she can set the workflow to run at month-end. Claude drafts and prepares the work, and it doesn't file anything for her; the sign-off remains hers.